Hannah's repository is called `image-processor`, and she is about to attach a prebuilt Model Context Protocol (MCP) server to a GitHub release. A teammate warned that she might have to rename the whole repository before the download link would be accepted.

The rule in question applies to MCPB packages, the prebuilt artifacts that the MCP Registry (currently in preview) accepts from GitHub or GitLab releases. For verification, the package URL, which is the `identifier` in `server.json`, must contain the string "mcp". There are two ways to satisfy this: the string can be part of the `.mcpb` file extension, or it can be in the name of the repository.

Hannah can therefore keep her repository name, as long as the URL ends in a file such as `image-processor.mcpb`. A URL like `https://github.com/username/image-processor-mcp/releases/download/v1.0.0/image-processor.mcpb` meets the rule both ways.